**Q: I'm curious how tool use evolved in Anthropic's TypeScript Bedrock SDK. Did tools, the runner helper and the streaming improvements all arrive together?**

No, they came in three steps spread over about two years of `@anthropic-ai/bedrock-sdk` releases:

- Version 0.10.0 (2024-05-30) added support for tools.
- Version 0.25.0 (2025-09-17) added support for the `toolRunner` helpers.
- Version 0.31.0 (2026-06-18) added lazy parsing of partial tool JSON input in streams.

An older installation can therefore have tool support while predating the helpers. A version from 0.10.0 through 0.24.0, for example, came out after tools were added but before `toolRunner` was.